**I took "agent" in `ccr_agent_created` to mean an AI agent someone built. Is that wrong for Claude Tag?**

Yes. The Activity Feed's names for Claude Tag events use three terms of their own:

* **Agent** means a Slack channel or a Slack workspace, so `ccr_agent_created` marks one of those being set up.
* **Proxy profile** means a Claude Tag Bundle, so `ccr_agent_proxy_profile_` events are about Bundles.
* **Proxy rule** means one of two things: a domain entry, or the hosts and paths that get a Bundle credential. Both appear as `ccr_agent_proxy_rule_` events.

These names also apply to changes made with the Claude Tag API, which is a Claude Enterprise-only beta.